**Worked example: ten days before payday with Personal Finance in Claude**

Anthropic's November 5, 2026 announcement of Personal Finance in Claude, a feature that answers questions from connected bank and card accounts, includes an illustration set late in the month, with payday 10 days away.

The user begins with "Where did my money go this month?" Claude adds up spending across the connected accounts and groups it by category. In the example the total is $4,309.37. More than half went to rent and utilities, and $1,024.51 went to food and drink.

Three follow-ups come next: "Is that more than usual?", "Anything else I'm missing?" and "So what's left before payday?" Claude checks previous months and points to a membership renewal. It then reports four payments that will leave the checking account before payday, and gives the remainder as $1,393.22.

The same conversation could go further. Asked whether anything looks off, Claude reads across every connected account and can flag charges that hit twice, unexpected fees, or a bill that has crept up all year. Asked "What's an APR, and what has mine cost me this year?", it explains the term and then totals the interest charged. Answers come in everyday language and draw on the user's balances and transactions.

Anthropic warns that Claude can make mistakes in its answers. A user relying on the $1,393.22 figure should ask which transactions are behind it and check important figures with the bank. The feature helps people understand their money and isn't designed to give investment advice.